Duplicate custom header names prevent a self-hosted Claude Managed Agents 0.20.0 server from starting, and the duplicates aren't always written identically. Because 0.20.0 takes underscores as hyphens, one name spelled with `_` and another spelled the same way with `-` count as the same header. That handling differs from 0.18.0. Go through `inference.headers` for the upgrade, find names that match apart from those two characters, and leave just one in place.